"Do I have to learn commands for this?" asks Noor, an office manager at an architecture firm who occasionally sends scale models to clients. She has no technical background and does not want to memorize a syntax just to get a box out the door.

With the Shippo plugin for Claude, the way in is ordinary wording. Its Claude marketplace listing says, "Just ask in plain language," and gives four examples of what to ask for: rate-shop a parcel, buy the right label, check a delivery status, or confirm an address before you ship. Rate-shopping means comparing the prices that different carriers charge. Noor could write that she wants to confirm the client's address, then ask to compare rates for the box, then ask to buy the label. A few days later she could ask for the delivery status.